A climbing-gym chain tried to run Claude's link to its route-setting database from one more host. Setup failed, the developer removed the half-finished install, and all that remains is a saved log line: `maximum of 2 non-archived certificates`.

The message comes from MCP tunnel setup in Claude Enterprise, and it means the tunnel has no room for another certificate authority (CA). Three steps clear it:

1. With an Owner, revoke a certificate that no install uses. Requests fail at once on any install whose CA is revoked, until an Owner adds it again or you replace it.
2. Continue the setup. Because the failed install was removed, this developer adds the host again, or the cluster for a cluster install. Had the install been left in place, running setup again would be the step.
3. Confirm the fix by testing the tunnel with a tool call.